**I ran `claude mcp login` for a remote server and it quit before opening a browser. It says the URL is missing, but I do have a `url` field. What's going on?**

Having the field isn't enough. Claude Code won't begin an OAuth sign-in for a remote MCP (Model Context Protocol) server when the configured `url` value can't be parsed as a URL. If Claude Code has no more specific configuration problem to report for that server, `claude mcp login <name>` prints this refusal in your shell:

```text
Couldn't complete authentication for "<name>": This server's URL is missing or not a valid URL, so sign-in can't start. Fix the URL in its MCP config (or set the environment variable it uses) and try again.
```

Look at the value itself, including any environment variable it refers to.